For debugging, a mock-interview trainer records only the calls that produce an interviewer reply. The background call that condenses the session is filtered out as noise, and now the team can't tell whether the right messages were removed.

That call is the on-demand compaction request (Claude API beta `compact-2026-09-04`), the one carrying `"compaction": {"type": "summarize"}`, and it belongs in the capture given to `prefix_diff.py`, the request-comparison script used in preserved-thinking migration. With it present, the script performs three more checks. It checks the compaction request's `system` and `tools` against the conversation's. It compares the `system` and `tools` of the adopting request, the first one that puts the `compaction` block in place, against the compaction request. And it checks that the range dropped from the history is the messages the compaction request carried, which is the team's open question.